**Q: I'm a law student, and I'm curious about something. If a tool like Spellbook cuts most of the hours out of contract work, what are lawyers supposed to do with the time they get back?**

A: Anthropic's case study on Spellbook names three things: judgment, negotiation, and strategy. It describes these as the reasons lawyers got into law, and says the time recovered through Spellbook's Claude-powered contract tools lets them focus there. Spellbook's agents draft and review contracts inside Microsoft Word, and the case study puts the saving at roughly 10 hours of lawyer work per agreement falling to about one. The older routine, as CEO Scott Stevenson described it, involved reading every line of 50-page contracts, editing manually, and copying and pasting between agreements.